**Two variables to inspect**

Diego, a mobile developer, receives a token in a team chat, exports it in his terminal, and launches Claude Code. He gets this message:

```text
Invalid auth token · Fix external auth token
```

He is about to ask for a new token because he thinks this one expired. The message means something else: the bearer token that Claude Code was about to send as a request header contains a character that an HTTP header can't carry, such as a line break, a curly quote, or a zero-width space. Claude Code stopped the request before sending it.

This form of the message points to a token from `ANTHROPIC_AUTH_TOKEN` or `CLAUDE_CODE_OAUTH_TOKEN`. The description after the second `·` says what is wrong with the value. Diego re-sets the variable it names and retypes the characters around the reported position instead of pasting from the chat again.